Wei volunteered to handle the paperwork for a Model Context Protocol (MCP) working group call. So far the agenda sits in a private document and the notes usually go out a week later.

Every MCP group meeting must have a public agenda, and that agenda must link Project Policies. The agenda, or a link to it, should be posted before the meeting as a GitHub Discussion in the Meeting Notes category of the modelcontextprotocol/modelcontextprotocol repository. Notes must be published to that same discussion within 48 hours.

Meetings also run under the Code of Conduct and the Antitrust Policy, whose Conduct of Meetings section requires agendas and minutes. For Wei, this means opening the discussion ahead of the call with the public agenda and the Project Policies link, then adding the notes there inside the 48 hours.